**Can basic Users work with projects in Claude?**

*I'm new to this and about to onboard my staff to Claude on a Team plan. Do I need to make everyone an Admin so they can start conversations and use projects?*

You don't. On Claude Team and Enterprise plans, all four built-in roles, which are User, Admin, Owner and Primary Owner, can create and modify chats and can use projects. Someone with the User role has both abilities, so there is no reason to promote staff just for everyday chatting and project work. One related setting is more restricted: enabling public projects is limited to Owners and the Primary Owner. On Enterprise plans, members set to "Custom roles" are a separate case, since they have no default permissions.